For a brewery's internal wiki, a developer wants three views: an index of the company's tailor-made Claude roles, a header for a single role, and a table of what that role allows.

The Claude Enterprise Admin API has one read endpoint for each view of these custom roles, and all take the `read:members` scope:

- `GET /v1/organizations/rbac_roles` lists roles.
- `GET /v1/organizations/rbac_roles/{rbac_role_id}` returns one role.
- `GET /v1/organizations/rbac_roles/{rbac_role_id}/permissions` lists that role's permissions.

The Python SDK places them under `client.beta.organization.rbac_roles`:

```python
client = anthropic.Anthropic()
role_id = "rbac_role_01CdEfGhIjKlMnOpQrStUv"

roles = client.beta.organization.rbac_roles.list(limit=20)
role = client.beta.organization.rbac_roles.retrieve(role_id)
permissions = client.beta.organization.rbac_roles.permissions.list(
    role_id, limit=20
)

print(role.display_name)
for permission in permissions:
    print(permission.action)
```

Custom roles are read-only through the API, so the wiki can show them but cannot change them.